Anthropic inspects a customer-owned Amazon S3 bucket before it completes the delete of that bucket's storage destination, and this fixes the order of teardown in Enterprise Frontier Safeguards (EFS, in beta) on Claude Platform. First the storage destination delete runs to completion. Next the organization removes the bucket's IAM roles. The bucket can be deleted last. The roles come out second because they are Anthropic's access, which must last through the delete.